**Q: My app has to react when an embedded Zoom meeting connects, starts reconnecting or finishes. What should I listen for?**

Listen for the `connection-change` event. The Zoom plugin's Embed Meetings guide, in Anthropic's knowledge-work-plugins repository, tracks meeting status in the Zoom Meeting SDK with `client.on('connection-change', ...)`. The payload carries a `state`, and the guide's example handles three values: 'Connected', 'Reconnecting' and 'Closed'. It treats 'Closed' as the meeting having ended and calls a function named `handleMeetingEnd()` at that point.

```javascript
client.on('connection-change', (payload) => {
  const { state } = payload;
  switch (state) {
    case 'Connected':
      console.log('Connected to meeting');
      break;
    case 'Reconnecting':
      console.log('Reconnecting...');
      break;
    case 'Closed':
      console.log('Meeting ended');
      handleMeetingEnd();
      break;
  }
});
```